Where a brand is kept decides which option to pick when starting a new design system from Claude's message box. If the design system already lives in a code repository, Claude Code can read that repo's tokens and components, and the option is Using Claude Code. To upload brand files, pull from connected tools or describe the brand, in an empty design system next to a new conversation, the option is Using Claude. This beta feature covers Pro, Max, Ultra, Team and Enterprise plans and leaves out Free.